Six endpoints repeat at every Zoom Phone outbound calling level. At the site level, for instance, they get the outbound calling countries and regions, update the countries or regions, list exception rules, add an exception rule, update an exception rule and delete an exception rule. The account, user and common area levels each have the same six. This set is laid out, with a granular OAuth scope beside each endpoint, in `granular-scopes.md`, a reference file of the Zoom plugin for Claude in anthropics/knowledge-work-plugins.